A stranger who DMs a bot run by the Claude Code Discord plugin does not, by default, reach Claude. Their message is discarded, and the bot answers with a code six characters long. Approval happens in the owner's assistant session with `/discord:access pair <code>`, which puts the sender on the `allowFrom` allowlist and confirms it on Discord. Rejection uses `/discord:access deny <code>`, which throws away the pending code and tells the sender nothing. This flow is the plugin's default DM policy, called `pairing`.